Staff at a museum created dozens of claude.ai projects for exhibitions that never opened, and a developer wants to label those idle projects "shelved". None of them appear in spend or activity listings.

List projects in the Compliance API is the bulk source that reaches them. It returns every project, including projects nobody has used and deleted classic projects, with each ID in `id`. It requires the Compliance API turned on and the `read:compliance_user_data` scope.

That scope is broad: a key that has it can read every chat, file, and project in the organization. The developer should keep it on a separate key, not on the one that sets project tags. He lists IDs with the first key and sets tags (beta, header `ce-project-tags-2026-10-09`) with the second.